A team building a language-learning tutor on the Claude API notices that different features come with different statements about stored data. A developer asks why one rule does not apply to everything the tutor calls.

Storage needs differ between Anthropic's APIs and features, and retention follows those needs. When a feature can do its job without storing customer prompts or responses, it might be eligible for zero data retention (ZDR). That is a possibility and not a guarantee, so the developer should confirm each feature in Anthropic's feature eligibility table.

Other features cannot work without storing something. For these, Anthropic designs for the smallest possible retention footprint and keeps only what is technically necessary for the feature to function. The tutor's team can sort its features into those two groups, then read each storing feature's documentation page to see what is held.